To permanently remove the `name`, `external_user_details`, `metadata`, and other details you gave Claude Platform about an end customer, delete that customer's user profile. Two kinds of data survive. One is the trust and safety records Anthropic keeps about the profile's ID. The other is your workspaces and their contents, files and message batch results among them. The irreversible operation is `DELETE /v1/user_profiles/{id}`, which looks like this in the Python SDK, where `profile_id` holds the stored `uprof_` ID:

```python
client = anthropic.Anthropic()

deleted = client.user_profiles.delete(profile_id)
```